**Before I touch production, I want a list of the values that Helm itself insists on. We have two Kubernetes installs of self-hosted Claude Managed Agents, one on 0.15.0 and one on 0.14.0, both going to 0.20.0.**

Both installs need `earlierNames` in the server values file, because `helm upgrade` requires it when you come from 0.15.0 or earlier. If an install uses `egress.mode: gateway`, its sandbox values file also has to name your server's Services, or `helm upgrade` fails.

The 0.14.0 install has one more requirement: `egress.mode` must be set in every sandbox values file. This applies to any upgrade from 0.14.0 or earlier.

Whatever release you start from, every copied values file also needs `release: 0.20.0` at the top level, or `helm upgrade` fails.